An app that relies only on a REST `join_url` is a different integration from one that embeds Zoom meetings through the Meeting SDK in Electron, so the first thing to establish is which one is being debugged. Electron also counts as a wrapper platform, along with Web and React Native, and these need additional runtime and bridge checks. Both points make up the opening check, confirming the integration surface, in the Meeting SDK Electron 5-Minute Preflight Runbook of the partner-built Zoom plugin for Claude.